**What is the virtual-agent.md file in the Zoom plugin for Claude, and where do its paths come from?**

It is an endpoint inventory for the Zoom Virtual Agent API. The Zoom plugin is a partner-built Claude plugin in the GitHub repository anthropics/knowledge-work-plugins, and the file sits in its rest-api skill at `skills/rest-api/references/virtual-agent.md`. It describes itself as the "authoritative endpoint inventory for Virtual Agent" and mirrors the official Zoom API Hub OpenAPI document for that product area. The HTTP methods and paths in it are generated from the `paths` object of that OpenAPI document. Each row lists a method, an endpoint, a short summary and an operation ID.